**The first `case` in the tool dispatch is a wildcard with an `if` on it. Wouldn't it be cleaner at the bottom?**

Moving it would break its purpose. Anthropic's Python orchestration mode example for the Claude API puts this guard first so that it wins over the named tools:

```python
match block.name:
    case _ if response.stop_reason == "max_tokens":
        output, is_error = "cut off at max_tokens, so not run", True
```

When a response was truncated at the output limit, every tool call in it matches here, so neither a `Workflow` fan-out nor a `bash` command executes. At the bottom, the `"Workflow"` and `"bash"` cases would match first and run those calls, which matters because bash is unsandboxed in this example. Each skipped call is still answered with a `tool_result` carrying that text and `is_error` set to true.